**Briefing for support leads: knowledge and context in Claude's Customer Support plugin**

*What it is.* The Claude marketplace lists a plugin called Customer Support, which makes Claude a co-pilot for a support team. Ticket triage, response drafting, escalation, research into customer context and knowledge base building all fall within its scope.

*What to connect.* The listing names a support platform, a CRM, a knowledge base and a project tracker as the tools to connect "for the richest experience." A team that has not connected these systems still has an option: it can supply context by hand and rely on the plugin's built-in frameworks.

*Finding answers.* When a customer asks a question, the plugin can research it across multiple sources. The command for this is `/research`, which looks up answers across the user's connected tools.

*Recording answers.* After an issue is resolved, the plugin can convert it into a knowledge base article. The `/kb-article` command does this job, creating self-service content from resolved cases. The aim, as the listing puts it, is "to reduce future ticket volume."

*How the pieces relate.* The knowledge base has two roles in this plugin. It is one of the four kinds of tools that a team can connect, and it is also something that the plugin helps build from cases the team has already resolved.